**Matching MCP header names regardless of capitalization**

Code that looks up an HTTP header by exact capitalization would miss `mcp-name` when it expects `Mcp-Name`. A Model Context Protocol (MCP) client or server on Streamable HTTP has to ignore case when it compares header names, because RFC 9110 defines these field names as case-insensitive. SEP-2243, dated 2026-02-04, states this as a MUST for both sides in its case sensitivity rule.